Priya runs product at a small scheduling startup and has no researcher on staff. She wants to learn why customers struggle with her app, but she has never planned a study and doesn't know where to begin.

The user-research skill covers this work. It belongs to the Design plugin in Anthropic's knowledge-work-plugins GitHub repository, in the file `design/skills/user-research/SKILL.md`, and it helps plan, conduct and synthesize user research studies. Phrases such as "user research plan", "interview guide", "usability test", "survey design" or "research questions" trigger it. It also applies when the user needs help with any aspect of understanding their users through research, so Priya's request fits even without those exact words.

She installs the plugin with two commands:

```bash
claude plugin marketplace add anthropics/knowledge-work-plugins
claude plugin install design@knowledge-work-plugins
```

She can then ask for a "user research plan".